To review a request for higher rate limits, or an operation on a workspace, vault or webhook, on Claude Platform on AWS, you don't need to set up data event logging. The same holds for external key, telemetry destination and compliance operations. AWS CloudTrail records all of these by default, because they are classified as Management events.